An open-source changelog editor kept receiving the same issue in different words: "I reach Claude through my cloud provider. Will the automatic file fixes work for me?" The maintainer decided to answer once, with a compatibility list in the project's README.

The fixes depend on Claude's text editor tool (`str_replace_based_edit_tool`), which lets Claude view and modify text files through commands that the application executes. Its status is stable on the Claude API and on each of these platforms:

- Microsoft Foundry
- Claude Platform on AWS
- Amazon Bedrock
- Amazon Bedrock (bedrock-runtime)
- Claude Models on Google Cloud (Anthropic managed)
- Claude Models on Google Cloud (Google managed)

Users of either Bedrock entry or either Google Cloud form can therefore use the tool. They also need a model that supports it, for example `claude-opus-5-6`.